# Why MCP Sampling Gained Tool Calling

In the Model Context Protocol (MCP), sampling is the feature through which a server sends its client a `sampling/createMessage` request to obtain a model response. It entered the protocol in the November 2024 spec. SEP-1577, "Sampling With Tools", is a Standards Track proposal that Olivier Chafik created on 2025-09-30 to address two weaknesses in the feature.

The first weakness was that sampling had no tool calling, which the proposal calls a cornerstone of modern agentic behaviour. A server author had two options. One was to imitate tool calls through complex prompting and custom parsing of the model's output. The other was to stay with simpler, non-agentic requests. SEP-1577 answered by adding two request params: `tools`, which carries tool definitions with JSON schemas, and `toolChoice`. With them, a server can drive its own agentic loop on the client's tokens while the user still supervises.

The second weakness was context inclusion, controlled by the `includeContext` param. Its definition was ambiguous, so implementing sampling completely was tricky. The proposal says that this ambiguity, together with other precautions that sampling needs, may have contributed to low adoption among clients. SEP-1577 soft-deprecated `includeContext` values other than `"none"`, which made context support explicitly optional. Clients became simpler to write as a result, and the change gave implementers an incentive to build context-free sampling.

SEP-1577 reached Final status and is kept as a historical record of the design as it was accepted. Protocol changes made after finalization do not appear in it, so the current MCP specification and its changelog are authoritative for requirements.